Feature availability is one thing that customer-managed encryption keys (CMEK) can affect. CMEK lets Anthropic encrypt certain data at rest that Claude stores with a key the organization holds in AWS KMS, Google Cloud KMS, or Azure Key Vault. With CMEK in use, some features can turn off and others can change. The set of affected features depends on which product the organization uses.